`event.data.type` decides what a Python webhook handler does for a self-hosted Claude Managed Agents worker. The event object comes from `client.beta.webhooks.unwrap()`, which verifies the delivery from its decoded raw body and headers. Any type other than `session.status_run_started` is ignored. A match schedules `drain()`, your coroutine that empties the work queue, and the handler answers without waiting for it.

```python
async def handle(raw: bytes, headers: dict[str, str]) -> dict:
    event = client.beta.webhooks.unwrap(raw.decode(), headers=headers)
    if event.data.type != "session.status_run_started":
        return {"status": "ignored"}
    asyncio.create_task(drain())  # keep a reference if your framework may GC it
    return {"status": "accepted"}
```